**Edge case: my plugins' ranges on a shared dependency are compatible, but the repo has no release tag inside the overlap. Does Claude Code's auto-update just give up?**

Not right away. If the ranges of the installed plugins overlap but no git tag falls within that overlap, auto-update falls back to the marketplace's current copy of the dependency. It then compares that copy's `version` with the ranges, and if the version is outside any installed plugin's range, it skips the update.

Take ranges `^2.0` and `>=2.1` with no matching tag: a marketplace copy at `3.0.0` falls outside `^2.0`, so the update is skipped. This differs from ranges that don't overlap at all, where auto-update leaves the dependency at its current version and `/plugin` lists an error.